A hobbyist making an iPad app for his book club's video meetings wonders how the screen should decide who is in the call and whose video to show. He could keep his own running guess, or he could rely on what the video library reports. The Zoom plugin's iOS Video SDK lifecycle guide, published in Anthropic's knowledge-work-plugins repository, chooses the second path: its fifth step says to "Handle participant and media callbacks as the source of truth." The matching flowchart stage is "Render remote state from events." Remote state here is what the app shows about the other people in the Zoom Video SDK session. In practice he updates the participant list and media views when those callbacks reach the delegates he registered earlier, and draws the interface from that event-driven information.